**Code execution and MCP connectors inside a Claude batch request: supported or not?**

Both are supported. All server tools work in Message Batches API requests: web search, web fetch, code execution, MCP connectors, advisor, and tool search.

The batch worker, which processes the requests in a batch, runs the same server-side agentic loop as the synchronous Messages API. That loop is the cycle in which the model calls a server tool, receives its output, and continues the turn. A workload that relies on these tools can therefore be submitted as a batch. Check each result's stop reason, because `stop_reason: "pause_turn"` marks a turn that did not complete.